Catching regressions before any person sees them is one goal of teams that are adding Claude Code to their CI pipelines. Automated PR review and test generation are other places in the pipeline where such teams are putting it to work. Anthropic describes these uses in a webinar that can be watched on demand, titled "Claude Code Advanced Patterns: Subagents, MCP, and Scaling to Real Codebases."